**An open case doesn't keep its messages alive**

A team that waits until day six to look at a Safety Case from Anthropic may find a flagged message gone. The clock runs from the message's own `created_at` for 28 days at most, an open case doesn't pause or extend it, and access can end sooner. Have your tooling fetch and save every flagged message the moment the case shows up. In the beta Safety Cases API, part of the Compliance API, each read reports the expiry time in `content_expires_at`.